**Q: So I've got my group made through the Claude API, and I see `role_ids` in the response. Can I just pass that same field in to give the group a role?**

You can't. The `role_ids` field of an `RBACGroup` object lists the RBAC Role IDs attached to the group, but it is read-only on the RBAC Groups API. The Create RBAC Group endpoint, `POST /v1/organizations/rbac_groups`, accepts only `name` in its body.

Role attachment is managed in the admin settings. A workable split for a Claude Enterprise organization (the only kind that can use this API) is to create the group through the API and then attach its roles in the admin settings. The API reports the attached roles in `role_ids` without offering a way to change them.